# Decision guide: picking a method with the Design plugin's user-research skill

Anthropic's Design plugin, published in the knowledge-work-plugins GitHub repository, includes a `user-research` skill that lists six methods: user interviews, usability testing, surveys, card sorting, diary studies and A/B testing. Every method comes with a best use, a sample size and a time estimate. The four questions below match common research goals to the skill's recommendations.

**Do you need numbers on what users think or prefer?** Run a survey. The skill rates surveys as best for quantifying attitudes and preferences, with a sample of 100+ and a time of 1-2 weeks.

**Are you choosing between specific design options?** Use A/B testing, which the skill lists as best for comparing specific design choices, over 1-4 weeks. No fixed participant count is given for it; the sample size is whatever statistical significance requires.

**Do you have one design or flow to evaluate?** Choose usability testing. According to the skill, it needs 5-8 participants and 1-2 weeks.

**Is the decision about information architecture, the way content is organized?** Card sorting fits, with 15-30 participants and 1 week.

Usability testing and A/B testing both concern concrete designs, but the skill separates them by task: the first evaluates a specific design or flow, and the second compares specific choices. Surveys and usability tests take the same 1-2 weeks, so a team deciding between them should look at its goal and at whether it can recruit 100+ respondents or only 5-8 people.